**commerce-trust-safety: pairing refusal cases with should-serve cases**

The second adversarial-eval rule in the commerce-trust-safety skill (commerce-builder plugin, anthropics/commerce-agents repository) reads: "Every refusal case has a should-serve counterpart in the same niche, so a suite catches over-refusal too". A refusal case is one the shopping or merchant agent should decline, and a should-serve case is one it should fulfil. The two are drawn from the same niche. For more on this, the skill refers readers to another skill, commerce-evals.